**Q: How do I install Anthropic's Design plugin?**

Run two commands, in this order:

```bash
claude plugin marketplace add anthropics/knowledge-work-plugins
claude plugin install design@knowledge-work-plugins
```

The first command adds `anthropics/knowledge-work-plugins`, the GitHub repository that hosts Anthropic's own plugins, as a plugin marketplace. The second installs the plugin named `design` from it, using the identifier `design@knowledge-work-plugins`. Once it is installed, you don't need to connect any outside tools before starting, because every command and skill in the Design plugin works without integrations. The plugin is primarily designed for Cowork, Anthropic's agentic desktop application, and it also works in Claude Code.